# How to add a service account to a workspace with curl

These steps use the Claude API's beta Create Service Account Workspace Member endpoint.

**1. Get a token.** Run `ant auth login --scope org:admin`, or obtain the token from a workload identity federation rule. Either route must yield an OAuth access token with the `org:admin` scope. An Admin API key cannot stand in for it.

**2. Collect the inputs.** The workspace's ID goes in the URL as the `workspace_id` path parameter. The JSON body carries `service_account_id`, the tagged ID of the account to add, and `workspace_role`, the role it receives in this workspace.

**3. Send the request.** Despite its name, the `ANTHROPIC_API_KEY` variable below has to hold the OAuth token from step 1.

```bash
curl https://api.anthropic.com/v1/organizations/workspaces/$WORKSPACE_ID/service_accounts \
    -H 'Content-Type: application/json' \
    -H 'anthropic-version: 2026-10-21' \
    -H "Authorization: Bearer $ANTHROPIC_API_KEY" \
    -d '{
          "service_account_id": "svac_01SDCCSbTxrXDpWc1phhtcfK",
          "workspace_role": "workspace_admin"
        }'
```

The `anthropic-version` header is an optional string. A second optional header, `anthropic-beta`, takes an array of `AnthropicBeta` values and is left out of this request.

**4. Read the result.** A successful call answers with status 200 and a `BetaServiceAccountWorkspaceMember` object, shown here with sample values:

```json
{
  "created_by_actor_id": "created_by_actor_id",
  "implicit": true,
  "service_account_id": "service_account_id",
  "type": "service_account_workspace_member",
  "workspace_id": "workspace_id",
  "workspace_role": "workspace_admin"
}
```